**Q: So REFINE_STEPS and MAX_COMMIT only matter when siege didn't get its goal certified during the rounds, right?**

Right. In /math-proof:siege, from the math-proof plugin for Claude Code, the proof tail is the stage after the rounds, in which proof.md is written, checked and finalized. It has a FULL and a SHORT form. REFINE_STEPS (default 2) and MAX_COMMIT (default 9) both apply to the FULL proof tail. A run whose final goal was certified during the rounds gets the SHORT tail instead. Unless the goal the run ends on was both proved and checked twice during the rounds, the run adds extra revision passes and a last wave of full proof attempts before finalizing.